An operations engineer at a parking-permit chatbot company sets `X-CITY-CODE` for the whole deployment through `ANTHROPIC_CUSTOM_HEADERS`. Meanwhile a developer writes `x-city-code` in application code. After an upgrade, the company's gateway logs show one city code per request, and both people ask where the second went.

The `anthropic` Python SDK 1.x treats names that differ only in upper or lower case as the same header. It merges four sources case-insensitively: `default_headers`, `extra_headers`, `with_options(default_headers=...)` and `ANTHROPIC_CUSTOM_HEADERS`. A later entry replaces an earlier one of the same name, whatever its casing.

When one value was meant to override the other, nothing needs editing. If the gateway relied on receiving both lines, send a single comma-joined value:

```python
client.with_options(default_headers={"X-City-Code": "north,central"})
```